**Q: If I start a Claude Code background session with `--chrome` and it gets retired and woken later, does it lose the flag? Also, why won't it just edit files in my checkout?**

The flag survives. Claude Code 2.1.169 (June 8, 2026) made background sessions preserve `--ide`, `--chrome`, `--bare`, `--remote-control` and other flags when a session is retired and then wakes again.

The editing block is deliberate. A background session can't edit a shared checkout until it enters a worktree, which it does with the `EnterWorktree` tool. The same release began telling background sessions about this rule, which avoids a wasted, rejected edit before they call `EnterWorktree`.